`CacheMissReason` is a union type in the Claude Messages API, so a value of this type is one of several member types. The union has six members in total. Three of them are `CacheMissModelChanged`, `CacheMissSystemChanged` and `CacheMissToolsChanged`, and three further types complete the set.

```text
CacheMissReason = CacheMissModelChanged or CacheMissSystemChanged or CacheMissToolsChanged or 3 more
```